`POST /v1/organizations/plugin_marketplaces/validate_repository` and `POST /v1/organizations/plugin_marketplaces/validate_archive` belong to the plugin marketplaces resource of the Plugins API, which only Claude Enterprise organizations can use. Both check marketplace content before the marketplace is connected. Although they use `POST`, an Enterprise Admin API key with the `read:plugins` scope can call them, since that scope includes marketplace validation. The connection itself is made in claude.ai.